# Questions and answers about agents and tools on the Claude API

**When should I use an agent rather than a workflow?**
A workflow, which is a structured series of predefined steps, is ideal when the exact steps for a task are known. An agent, where Claude decides how to use the tools it is given, is better when those steps are unclear.

**What does a minimal agent tool set look like?**
The Claude Academy course Building with the Claude API uses three datetime tools. `set_reminder` creates a reminder for a specific time, `add_duration_to_datetime` adds time to a given date, and `get_current_datetime` gets the current date and time.

**Does Claude call every tool for every request?**
No. In that example, "What's the time?" takes only `get_current_datetime`. "What day of the week is it in 11 days?" takes `get_current_datetime` and then `add_duration_to_datetime`. A gym reminder for next Wednesday might take all three tools in sequence.

**Which tools does Claude Code rely on?**
Generic ones. Among them, `glob` finds files, `grep` searches their contents, `read` reads any file, `write` creates any file, `edit` modifies files, and `bash` runs any command. Claude Code is a model of abstract tool design.

**Can one tool set serve both hands-off and interactive use?**
Yes. Consider a social media video agent with `bash`, `generate_image`, `text_to_speech` and `post_media`. It can simply create a video and post it. It might instead produce a sample image, get the user's approval, and then move on to creating the video.